**How do I tell Zoom RTMS I'm done with a stream, and which socket does that message go on?**

Send `STREAM_CLOSE_REQ` over the signaling socket, not the media socket. The RTMS connection reference in the Zoom plugin (`partner-built/zoom-plugin` in Anthropic's knowledge-work-plugins repository) says a backend can request a clean shutdown this way:

```javascript
signalingWs.send(JSON.stringify({
  msg_type: 21, // STREAM_CLOSE_REQ
  rtms_stream_id: streamId
}));
```

Here `signalingWs` is the signaling WebSocket and `streamId` is the RTMS stream's ID. Be careful with the number 21. The same reference warns that the March 2026 changelog did not publish numeric values for the new message types, so check the protocol definitions before hard-coding it.